Of the three architectures covered for Zoom Meeting SDK Windows apps, two remove the `bin/aomhost` directory and one keeps it and fills it. x64 and ARM64 deployments delete it. The remaining architecture needs the Microsoft VC++ (Visual C++) runtime DLLs in two places, `bin` and `bin/aomhost`. According to the partner-built Zoom plugin's deployment guide in Anthropic's knowledge-work-plugins repository, that architecture is x86 (32-bit).